**Four Teams on Claude Managed Agents, Compared**

Anthropic's announcement of May 19, 2026 described four teams building on Claude Managed Agents. Three features appear in their work. Dreaming reviews past sessions and refines agent memory. Outcomes grades an agent's output against a rubric. Multiagent orchestration lets a lead agent delegate parts of a job to other agents.

| Team | Work | Features described | Figure reported |
|---|---|---|---|
| Harvey | Complex legal work, such as long-form drafting and document creation | Dreaming | Completion rates up about 6x in Harvey's tests |
| Netflix's platform team | Analysis of logs from hundreds of builds across different sources | Multiagent orchestration | No result figure given |
| Spiral by Every | Writing agent behind its API and CLI | Multiagent orchestration and outcomes | No result figure given |
| Wisedocs | Document quality check agent | Outcomes | Reviews 50% faster |

The two teams using orchestration parallelize different things. Netflix's agent analyzes batches in parallel and reports only patterns worth acting on, because changes affect thousands of applications and what matters is finding issues that recur across many of them. Spiral splits work by role: a lead agent on Haiku fields requests and poses quick follow-up questions when needed, and subagents on Opus do the drafting, running in parallel when a user asks for multiple drafts.

Harvey and Wisedocs were each described with one of the three features. Harvey's agents carry what they learned from one session to the next, including filetype workarounds and tool-specific patterns. Wisedocs grades each review against its internal guidelines, and its faster reviews stayed aligned with the team's standards.